An analyst reviewing an agent's summary of a company will want to trace its statements back to primary sources through citations. That grounding became easier on the Claude Platform on May 18, 2026, for due-diligence workflows, earnings analysis, and financial research agents. The improvement was richer SEC filing data in the results, and the tool that returned it was the web search tool.